Some Claude Code instruction files are absent from the **Memory files** list of `/context all` without anything being wrong, because they load on demand and not at launch. The sign that one has loaded is a `Loaded` line in the terminal giving its path. You can check a new file of this kind by making it in your shell (don't ask Claude to write it) and having Claude read a file in the same folder. This applies to a `CLAUDE.md` located in a subdirectory of the working directory.